# Design note: a credential setup form for Claude API vaults (beta)

Our internal form collects values and sends them to `POST /v1/vaults/{vault_id}/credentials` for our Managed Agents deployment. This note records how the form treats token renewal and fields that can't change.

## Renewal is an optional panel

An `mcp_oauth` credential (OAuth for an MCP server) is valid without `refresh`, so the panel starts collapsed. Opening it means the API should fetch a new access token when the current one expires, and four inputs become mandatory:

| Field | Purpose | Maximum length |
|---|---|---|
| `client_id` | OAuth client ID used when refreshing | 1024 |
| `refresh_token` | Token used to get a new access token | 8192 |
| `token_endpoint` | URL used to refresh the access token | 2047 |
| `token_endpoint_auth` | How the client authenticates to that URL | Object, not a string |

Two more inputs in the panel stay optional. `resource` is the OAuth resource indicator, limited to 2047 characters. `scope` is the OAuth scope for the refresh request, limited to 8192. Each has a minimum length of 1, so the form omits a blank one and doesn't send an empty string.

## Expiry picker

`expires_at` sits outside `refresh`, next to `access_token`. It is optional, takes RFC 3339 format and must be in the future, so the picker disables past times.

## Fields fixed at creation

The form asks for confirmation on two values, because neither can be changed after the credential is created. One is `refresh.client_id` on an `mcp_oauth` credential. The other is `secret_name` on an `environment_variable` credential, the variable name of 1–255 characters that matches `^[A-Z_][A-Z0-9_]*$`. Our edit screen shows both as read-only.